**Self-hosted sandbox: pending tool events and leftover data**

We run the sandbox for Claude Managed Agents on our own infrastructure. Two questions. What might an unanswered `agent.tool_use` event be waiting for? And who cleans up the tool data that ends up on our machines?

**Answer:** With a self-hosted sandbox in Claude Managed Agents (beta), an `agent.tool_use` event can be pending because your sandbox has not yet returned the tool's result. When you see one outstanding, check whether your sandbox still owes that result.

As for cleanup, it belongs to you. Copies of tool inputs and outputs that sit on your own infrastructure are yours to keep or remove, so decide how long to hold them and delete them yourself.